**Do I need a third-party package to verify Inference hooks signatures in Python?**

No. For this Claude Enterprise feature, the standard library is enough:

```python
import base64, hashlib, hmac, time

def verify(secret: str, headers: dict[str, str], body: bytes) -> bool:
    h = {name.lower(): value for name, value in headers.items()}
    try:
        message_id = h["webhook-id"]
        timestamp = h["webhook-timestamp"]
        signatures = h["webhook-signature"]
        signed_at = int(timestamp)
        key = base64.b64decode(secret.removeprefix("whsec_"), validate=True)
    except (KeyError, ValueError):
        return False
    if abs(time.time() - signed_at) > 300 or not key:
        return False
    payload = f"{message_id}.{timestamp}.".encode() + body
    expected = b"v1," + base64.b64encode(
        hmac.new(key, payload, hashlib.sha256).digest()
    )
    return any(
        hmac.compare_digest(expected, candidate.encode())
        for candidate in signatures.split()
    )
```

It returns False for absent headers, a timestamp that is stale or unparseable, an undecodable secret, and an empty key, with which anyone could forge a signature. The comparison uses bytes because `compare_digest` raises on non-ASCII `str` input. If you prefer a package, the Standard Webhooks project publishes verification libraries for most languages.